**Q: On Android, I assume I reach Zoom's AI Companion controller through the in-meeting service rather than straight from the SDK singleton. Correct?**

Correct. In the Zoom Meeting SDK for Android, as shown in Java by the AI Companion reference of the partner-built Zoom plugin for Claude (Anthropic's knowledge-work-plugins repository), you import `us.zoom.sdk.*`, get the in-meeting service from `ZoomSDK.getInstance().getInMeetingService()`, and then call `getInMeetingAICompanionController()` on that service. The call returns an `InMeetingAICompanionController`, the object used to check AI Companion status and available features.

```java
import us.zoom.sdk.*;

InMeetingService inMeetingService = ZoomSDK.getInstance().getInMeetingService();
InMeetingAICompanionController aiController = inMeetingService.getInMeetingAICompanionController();
```